Every placeholder in an ip-legal practice profile should be something the user deliberately chose to skip, not a question that scrolled past unnoticed. To make that true, Claude is instructed to pause before writing the profile and say: "Before I write your practice profile, here's what's still open: [list]. Want to fill any of these now, or leave them as placeholders?" The enforcement posture, approval matrix and portfolio list are singled out as the items to watch. This ban on silent gaps appears in the `cold-start-interview` skill in Anthropic's claude-for-legal repository.